For months, a veterinary clinic chain's script has listed and read claude.ai chats from its Claude Enterprise organization without trouble. The developer now adds a step that removes abandoned training conversations and plans to reuse the same key.

That key won't do if it carries only `read:compliance_user_data`, the scope that covers retrieval in the Claude Compliance API. Delete chat, Delete file, Delete project document and Delete project each require a second scope, `delete:compliance_user_data`. It is granted separately from the read scope when the Compliance Access Key is created, so the removal step needs a key that was given it at creation.

Both scopes exist only on Compliance Access Keys (`sk-ant-api01-...`), which are created in claude.ai. Switching to an Admin API key (`sk-ant-admin01-...`) is no shortcut: the chat, file, project and attachment endpoints answer such calls with 403 Forbidden.